**Retail AI governance in Anthropic's guide**

Anthropic's Enterprise AI Transformation Guide for Retail says that retail AI governance must address privacy regulations and consumer protection standards while enabling rapid experimentation and innovation. The governance framework should cover four areas: customer data privacy (including regulations such as GDPR and CCPA/CPRA), brand safety, accessibility, and advertising standards. The guide advises working with the legal team to define requirements specific to the retailer's markets and jurisdictions, and maintaining audit trails that show consent status when personalizing experiences.